A two-person SEO (search engine optimization) consultancy handles very different jobs in one month: an old blog losing traffic, a site move, a client expanding abroad. The partners would like one set of tools for Claude that spans this kind of work.

Search Console Skills, a Claude marketplace plugin made by Automations.app, is described in its listing as "12 advanced Search Console SEO operations skills." The listing names nine areas that they cover: content decay, search demand, CTR (click-through rate) experiments, competing URLs, localization, brand strategy, migrations, structured data and decision logs. The fading blog falls under content decay, the site move under migrations, and the expansion abroad under localization, so all three of the partners' jobs match areas that the plugin's description names.